Rather than designing a custom schema for driving a browser, controlling a desktop, editing a file or running bash, a developer on Claude Platform can adopt one that Claude was trained on. The benefit is reliability, since a trained-in schema is the interface Claude already expects. The responsibility for execution does not move, though: the command, edit or click still happens in the developer's application. Tools that pair a published, trained-in schema with client-side execution are known as Anthropic-schema client tools.